**Confirming Claude did not sign back in to AWS**

Once you have stopped sign-ins and revoked sessions on a Claude Tag AWS role, confirm that Claude obtained no new credentials. CloudTrail needs a few minutes before new events appear, and the place to look is either a multi-region trail or US East (N. Virginia). A successful sign-in dated later than your revocation calls for rechecking the step that blocked new sign-ins and revoking sessions a second time. The event to search for is `AssumeRoleWithWebIdentity` on that role.